`BetaManagedAgentsBedrockMultiagentCoordinatorParams` is the request type for multiagent orchestration of an agent in the beta Claude Managed Agents API for Amazon Bedrock, where orchestration is configured through a coordinator. Its response counterpart, `BetaManagedAgentsBedrockMultiagentCoordinator`, is the resolved configuration as returned on the agent. Each is the sole member of a multiagent type.

```
BetaManagedAgentsBedrockMultiagentParams = BetaManagedAgentsBedrockMultiagentCoordinatorParams
BetaManagedAgentsBedrockMultiagent = BetaManagedAgentsBedrockMultiagentCoordinator
```